The Messages API carries thinking, Claude's reasoning before a reply, on seven platforms and for all models. They are the Claude API, Claude Platform on AWS, Claude Models on Google Cloud (Anthropic managed), Claude Models on Google Cloud (Google managed), Amazon Bedrock, Amazon Bedrock (bedrock-runtime) and Microsoft Foundry. On every one of them, the status of thinking through the Messages API is Available.